**Why a long MCP call stays in the foreground in Claude Code**

When a Model Context Protocol (MCP) tool call passes two minutes and still hasn't become a background task, it may fall under an exception. An elicitation dialog waiting for user input holds the call until the dialog is closed. IDE server calls don't move to the background. Subagent calls don't either, with the exception of an MCP task (a server-run job) in the cloud. Non-interactive runs with the `-p` flag are also excluded from Claude Code's automatic backgrounding by default, and the way to opt them in is setting `CLAUDE_AUTO_BACKGROUND_TASKS` to `1`.